**I'm writing a parser for tool outputs in Claude traces. My tool returns a plain string, so will the span attribute be that plain string?**

No. On OpenTelemetry tool spans from the Claude API and the Anthropic SDK, the Content attribute `anthropic.tool_result.content` is a JSON string holding an array of content blocks. It contains the `content` of the tool result that goes back to the model. A string `content` is wrapped as an array with one `text` block. On the Messages API, a server tool result whose `content` is a single object, such as a `code_execution_result`, becomes an array with that object.

Error results are recorded the same way, with one exception: Managed Agents tool uses where the connection to the MCP server failed.